**Response rows of Get Skill Usage.** The Claude API's beta Get Skill Usage endpoint, `GET /v1/organizations/analytics/skills`, returns a `data` array of `BetaAnalyticsSkillActivity` rows. Every row carries metric objects for individual products: `chat_metrics` for claude.ai, `claude_code_metrics` for Claude Code, `cowork_metrics` for Cowork and `office_metrics` for Office Agent. The `office_metrics` object is divided further by Office product into `excel`, `outlook`, `powerpoint` and `word`. The endpoint is available to organizations on a Claude Enterprise plan and requires an API key with the `read:analytics` scope.